**Troubleshooting: my agent shows few progress updates**

*Symptom.* An agent built on the Claude API with Claude Opus 5.6 keeps calling tools, but the activity feed in the application has little to display. The feed relies on progress updates, the brief notes Claude writes before tool calls, which are a beta feature.

*First, rule out the display setting.* On Claude Opus 5.6 the default `display` value is `"omitted"`, which returns update blocks with no text. Setting `display: "updates"` with the `thinking-display-updates-2026-08-18` beta returns the text. If that is already in place, Claude may be writing fewer notes.

*Cause 1: high effort.* Check the effort setting on the request. Claude Opus 5.6, like the other models that support progress updates, produces fewer of them when effort is higher.

*Cause 2: a long run of tool calls.* Look at how far into the task the silence begins. Updates thin out over long tool-call chains, so a busy agent can fall silent while still working.

*Fixes.* You have two ways to prompt Claude for updates when it writes few:

1. Put a request for progress updates in the system prompt.
2. Follow the pattern called "Reminding a quiet agent to send progress updates." Your code counts the tool-calling steps that pass without an update and sends a turn-scoped system message asking Claude for one.

*What is normal.* When streaming, several seconds can pass before an update appears, and that pause is expected. A single tool call with no note before it is also within normal behavior, because Claude can skip any update.